Setting up your own profile in the openshell-policy quickstart (anthropics/claude-quickstarts) begins with a signing key, since each ceiling, the upper limit on an agent's network access, must carry a person's signature. Location matters: the key is generated on the machine of the policy owner and not on the host that runs the sandboxes. The entry that goes into `policy/signers.yaml` is printed when the key is made, by `agentpolicy ceiling keygen --key <file> --identity <you@corp>`.